An engineer at a logistics company wants the agents for her shipment-routing tool to run on a server that her own team operates. She has heard that such a server lets her pause a misbehaving agent, and she wants to know how to get access to it.

The product she needs is self-hosted Claude Managed Agents, and access to it is requested through the Anthropic account team. Contacting that team is her first step.

Her company may already have access through one of its Claude Console organizations. If she belongs to such an organization, she signs in to the Claude Console at `https://platform.claude.com` and switches to that organization. Otherwise, the request goes to the Anthropic account team.